**How to interpret `coordinate`, `start_coordinate` and `region`**

In `computer_toolset_20260801`, the Claude API computer use toolset, a `coordinate` of `[500, 300]` means 500 pixels across and 300 pixels down from the top-left corner of the full-display screenshot your application returned. `start_coordinate`, `region` and the position that `cursor_position` reports are measured in those same screenshot pixels. When screenshots are scaled down before being sent, Claude's coordinates describe the smaller image, so the application has to scale them back up before acting on the real display.

```json
{ "name": "left_click", "toolset_name": "computer", "input": { "coordinate": [500, 300] } }
```